Two things to check before having Claude Duet sign in with a saved password are the vault that holds the login and the kind of account it belongs to. Logins in a Personal or Private vault, on a US Individual or Family account at 1Password.com, are the ones named as working with the 1Password connector, which links 1Password to Claude Duet.